A user profile that appeared in your last list of restricted and banned Claude Platform profiles but is missing now either was deleted or shows no open restriction or ban. Noticing changes like this is your job, because Anthropic doesn't announce the opening or ending of these enforcement actions through webhooks. The method is polling: request the list on a regular schedule, then compare what you saved last time with the current `enforcement_status` and `enforcement_actions`.